Tool result clearing is a token-saving option for conversations that use the Claude API computer use tool. Its advantage is that thinking stays valid after results are cleared. Its limitation concerns the API's limits on image count and request size: a screenshot that has been cleared continues to count toward both. A long agent loop therefore still needs another measure for those limits, either on-demand compaction (beta) on models with preserved thinking or pruning of older screenshots on other models.